# Design review: a shopping assistant limited only by its system prompt

**Proposal.** A team building a shopping assistant on Claude Platform wants to offer Enterprise Frontier Safeguards (EFS) to all of its end customers, meaning its own customers who use the assistant. It has labeled the assistant non-promptable, a class for offerings that reliably limit the instructions to Claude, the output from Claude, or both. In the design, shoppers type freely into a chat box, a system prompt tells Claude to discuss only the catalog, and Claude's reply is displayed as written.

**Finding.** The label isn't supported. Shoppers ask in their own words, so the instructions are open-ended even with a system prompt in place. The case therefore rests on limited output, and nothing in the product enforces that limit. A system prompt on its own is insufficient; the restriction has to come from guardrails in the product. An assistant qualifies on the output side when people get only what the product allows, such as listings from the catalog.

**Why it matters.** EFS sets separate requirements for the two classes. The team's plan for whom it can serve, and its count of user profiles, both follow from the class. As a promptable offering, the assistant could serve only eligible end customers with EFS.

**Requested changes.**

1. Add guardrails so that shoppers receive only catalog listings, or reclassify the assistant as promptable.
2. If doubt remains, tell the Anthropic account team what shoppers can enter, what they see, and how the limit is enforced. Treat the assistant as promptable while waiting.
3. Classify it again before showing Claude's output where only catalog data appeared, or before accepting links or file uploads.